Recording an email thread on a HubSpot deal means storing its subject, a brief summary and a time, and linking the activity to the contact as well as the deal. Each piece has its own property:

- The thread subject goes in `hs_email_subject`.
- The short summary goes in `hs_email_text`.
- The time of the thread's latest message goes in `hs_timestamp`.

In the invented sample, the activity is tied to Sarah Lin and to the deal "Acme Q2 Expansion". This write is the execute step in the log-email example of crm-autopilot, a skill in Anthropic's small-business plugin.